`~~design tool` is one of the connector categories in the design plugin of Anthropic's knowledge-work-plugins repository, and the placeholder stands for whichever design tool the user connects. The MCP server (tool connector) that the plugin includes for this category is Figma. Its CONNECTORS.md names three other options: Sketch, Adobe XD and Framer. Because the plugin describes workflows by category, any MCP server for a design tool works in this slot.